The founder of a company that builds precision components reads that AI agents can now operate factory and lab equipment through a common specification. She wants to know whether a business like hers is eligible to try it and how to get in.

What she read about is the Model Hardware Standard (MHS), a shared specification for AI agents to safely operate physical devices. Anthropic announced its research preview on Aug 27, 2026, and opened it to a first group made up of two kinds of organizations: scientific research labs and advanced manufacturers.

Entry was not automatic. Anthropic stated that access is by application, so the step for her company, as an advanced manufacturer, is to apply for access. A scientific research lab would take the same route. The changelog entry carried a Beta label, which she notes when describing the preview to her team.